**One thin sentence for the most important entry**

In a company's internal search tool, the flagship product appears in dozens of documents, yet its result card shows a single sentence. The developer has started rewriting such cards by hand.

That sentence is what a node starts with in the Claude Cookbook knowledge graph guide: the one-line description from whichever document mentioned the entity first. The guide's entity summarization step improves on it for hub nodes, the entities that show up in many documents. It pools every mention, adds the graph neighborhood (the node's known relations) as context, and has Claude synthesize a full profile. The guide uses `claude-sonnet-5-5` for this because the model needs to weigh conflicting evidence across documents.

The developer can run this for the most connected nodes and store each profile on its node. The summaries become the node content surfaced in search results or fed to downstream question answering.